**A 23% spread between identical setups**

How large must a measured cost difference be to count? One Claude Sonnet 5.5 run in Anthropic's prompt cache comparisons gives a sense of the noise: two sessions that should have matched came out up to 23% apart. Averages over three runs that differ by a few percent therefore show no clear winner. The matched pair was the plain 5-minute cache setting and the keep-alive strategy in a pause-free session, where keep-alive has no refresh requests to send.